**Subagents in Claude Code**

Subagents are what Claude delegates work to inside Claude Code. Handing a task to subagents lets independent pieces of work proceed in parallel, and it keeps the main conversation with the user focused. Delegation is one of the built-in behaviors that help a plain prompt in a fresh session work well in most cases without any setup by the user.